A low-code automation tool at a dental-supply wholesaler offers only a generic web-request step: a URL and a table of headers. The developer wants it to fetch Claude token counts and has to know what goes in the table.

The Usage and Cost Analytics API is in beta, and a direct HTTP call carries three headers on every request:

```text
GET /v1/organizations/analytics/usage
anthropic-beta: analytics-usage-cost-2026-08-24
anthropic-version: <version>
x-api-key: <key>
```

The third header is the credential. A key travels in `x-api-key`. With an access token, the developer removes that row and sends `authorization: Bearer <token>` in its place. The same headers apply to `GET /v1/organizations/analytics/cost`.

Only direct calls need the first two headers set by hand. The Anthropic SDK and the `ant` CLI send `anthropic-beta` and `anthropic-version` automatically.